A developer building a live trivia-research agent on the Claude API wants the model to see a running clock each turn. She has two drafts: one sends the time as its own message, and the other adds it to the user's message.

The preferred form is a new message, specifically a mid-conversation system message, which is a system message sent partway through the conversation. It applies where the model accepts one, so she should confirm that for her target model.

Where the model doesn't accept one, she uses the in-message form and puts the elapsed time at the end of the newest user message. Old clocks then pile up in the history, and she should leave each exactly as it was sent. Updating or deleting them would rewrite earlier content, and the cached prompt prefix would no longer match.